**Comparing the three agents in the Feature Dev plugin**

The Feature Dev plugin from the Claude marketplace deploys three specialized agents, each named for the kind of work it does: `code-explorer`, `code-architect` and `code-reviewer`. They differ in the question they address and in what they produce.

| Agent | What it does | What it produces |
|---|---|---|
| `code-explorer` | Traces execution paths and maps architecture layers | An understanding of existing patterns in the codebase |
| `code-architect` | Proposes more than one way to implement the feature | Multiple approaches, each with clear trade-offs |
| `code-reviewer` | Looks for bugs, security issues and convention violations | Findings that carry confidence scores |

The first two agents look in different directions. `code-explorer` is concerned with what is already there: it follows how execution moves through the code and lays out the layers of the architecture so that established patterns become visible. `code-architect` is concerned with what could be built, and it offers several implementation approaches rather than a single answer, stating the trade-offs among them.

`code-reviewer` has the checking role. Its three targets are defects in the code, security problems, and places where the code breaks conventions. Each finding it reports is scored for confidence.

Taken together, the three agents cover the areas named in the plugin's marketplace description: codebase exploration, architecture design and quality review.